**The point at which Claude Opus 5.6 gives way to Claude Fable 5.2**

A team builds an agent that investigates failures in a manufacturing line over long sessions. It runs on Claude Opus 5.6 with tuned prompts, yet it misses the hardest test cases. Someone proposes changing models right away.

The capability-first approach to choosing a Claude model sets a specific condition for that move. Switch from Claude Opus 5.6 to Claude Fable 5.2 if evals at `xhigh` or `max` effort still fall short on demanding reasoning or long-horizon agentic work. Effort is the parameter that trades intelligence for speed and cost, and evals are tests of the team's own use case.

The team therefore reruns its failure cases on Claude Opus 5.6 at `xhigh` or `max`. If results still miss the requirements, it moves to Claude Fable 5.2 (`claude-fable-5-2`), after checking the migration guides for that model's breaking changes.